# Which Sign-In Setting Applies? A Guide for Third-Party Claude Desktop Administrators

Claude Desktop v1.19367.0 (2026-07-07) added several identity features for third-party (3P) deployments. Each addresses a different sign-in, so start from the service involved.

**Is it inference through Azure AI Foundry?** Use `inferenceFoundryAuthFlow`, which selects how interactive Microsoft Entra ID sign-in runs. The release offered two values:

| Value | What the user experiences |
|---|---|
| `device-code` (default) | A code to enter at `microsoft.com/devicelogin` |
| `browser` | The system browser opens for an authorization-code (PKCE) sign-in |

A third value, `broker`, followed in v1.24012.0 (2026-07-21) for Windows and macOS only.

**Is it Microsoft 365?** The relevant key is `microsoftAuthBroker`. Setting it to `disabled` forces sign-in through the browser instead of the native Company Portal or the Windows account broker.

**Must Claude change things in Microsoft 365?** The same release let administrators grant write scopes through managed configuration. They covered sending mail, editing calendars and files, sending Teams chat, and mailbox settings. This is a matter of permissions, separate from how the sign-in runs.

**Is it Bedrock?** Users who sign in with Bedrock SSO or an AWS profile gained a "session expires soon" warning, which gives them a chance to re-authenticate before an error occurs.

**Does a task run longer than the access token lasts?** The release added support for background agents, so long-running tasks stayed signed in after the identity provider's access token expired.